**What does the finished ERP scope part of a plant profile look like after onboarding with Claude for Manufacturing?**

The `onboarding` skill's ERP scope reference file, `erp-scope.md`, closes with a sample `### ERP scope` section for the plant profile. ERP scope describes what the plant's ERP holds and which part of it belongs to this plant. The sample has nine lines: Record types, Subsidiary, Locations, Parts, Part revision, Cost fields, Production work orders, Source of truth, and RFQ stale after. A few of them read:

```markdown
- **Subsidiary:** Example Manufacturing (ID 3)
- **Locations:** Fairview Plant (ID 12), Fairview FG (ID 14)
- **Production work orders:** MES only
- **RFQ stale after:** 5 business days (default, not plant-set)
```

The subsidiary, locations, names and dates in the sample are made-up examples, so a real plant's section holds its own values.